Bundle credentials in the Claude Tag API (beta, Claude Enterprise only) don't apply to requests that domain entries don't cover. The API still accepts the hosts of such requests in a credential's `allowed_hosts`, the list of hosts meant to get the credential. In an environment that Anthropic hosts, the uncovered requests include those to GitHub and those that come from Claude's fetch tool.